No tool loop can run in the middle of a Claude API batch, since every batch request gets exactly one shot. A support-ticket triage agent that looks up an order and then a policy would seem to be shut out of the 50% discount. Sometimes there is a way in: fetch the order and the policy beforehand, and send them with the ticket as a single request. The model then reasons differently than it would step by step, so the redesign counts as an architecture decision rather than a setting. The approach is called flattening the tool loop.